Interactive `org:admin` OAuth tokens, obtained through the `ant` CLI for Anthropic's Admin API, are short-lived. The value exported into `ANTHROPIC_AUTH_TOKEN` won't keep working indefinitely, and the sign is a 401 response. The fix is to run the same export again, using the dedicated `admin` profile that was logged in with `--scope "org:admin"`:

```bash
export ANTHROPIC_AUTH_TOKEN=$(ant auth print-credentials --profile admin --access-token)
```